**Q: Am I right that the Claude API's main messages endpoint accepts images as well as text, and that token counting lives at its own path?**

Both points are right. In the Claude API beta reference, Create a Message takes a structured list of input messages with text and/or image content, and the model generates the next message in the conversation. Counting has a separate endpoint, Count tokens in a Message, which counts the number of tokens in a Message:

```
POST /v1/messages
POST /v1/messages/count_tokens
```

Each one is a POST. Use `/v1/messages` when you want the model's next message, and `/v1/messages/count_tokens` when what you want is the token count.